"The Symptom" is step five of the Zoom plugin's Meeting SDK triage intake, a checklist in the partner-built Zoom plugin for Claude. Its instruction is to pick one bucket for the reported problem. There are four buckets to choose from: signature/auth, web environment, UI/customization, and media. Each bucket comes with example phrases, such as "Invalid signature" for signature/auth and "no audio/video" for media.